A decade of data harmonization and standards work done in months is one researcher's account of using Claude. A medicinal chemistry group reported building an agent with Claude that flags liabilities and surfaces the series worth advancing; its researcher added that Claude extracts structure-activity trends from dense SAR (structure-activity relationship) tables and converts chemistry in images into reaction steps and SMILES molecule notation. Neither statement specifies a model version. Both are testimonials on Anthropic's page for the Claude Team plan for scientists.